**Verifying an export that mixes child organizations**

A parent organization holding one export of Access Transparency events from several child organizations should divide it per organization before checking it against the transparency log (beta). Each verification targets a single organization UUID, and events carrying any other `organization_uuid` are failed with exit status `1`. After dividing the export, run Anthropic's open-source verifier once per part with `axt-verify events FILE`, setting the `--org` flag to the UUID of the child organization that the part belongs to.